`multiagent.multiagent_20261001.subagents.enabled` belongs to the `anthropic_beta_agent` data source in the Anthropic Terraform provider and covers how a Claude Managed Agents agent spawns session threads. It has two read-only attributes. `inline_agents` says whether the agent can define inline agents, which are not saved, when it spawns session threads. `predefined_agents` is an Attributes List of saved agents that the agent can spawn as session threads, each resolved to a specific version.